Choosing a growth strategy for organic search is the aim of one skill that Automations.app includes in its Search Console Skills plugin for Claude. To get there, the skill assesses query cohorts of three kinds, namely brand queries, non-brand queries and ambiguous ones. Its marketplace description says that it makes no claims about hidden queries or incremental lift. The skill is named `sc-brand-portfolio-strategy`.